Step 1 of the prior-model procedure in Claude for Manufacturing's `adapt-prior-model.md` reads the open CAD model without touching it. Working read-only, Claude records the model's name, document reference and version number; its parameters and which of them drive geometry, following `parametric-check.md`; its bodies and sketches by name; and whether it has unsaved changes. Unsaved changes halt the run. Claude is told to stop and ask the user to save or discard that work themselves, because a save-as would carry it into the new document.